**`Anthropic.ToolUnion[]` and `Anthropic.ToolResultBlockParam` for async tools**

`Anthropic.ToolUnion[]` types the `tools` array in the Claude TypeScript SDK, and it holds the wait tool that async tools on the Messages API require. `Anthropic.ToolResultBlockParam` types the early answer to a slow call, which has `status: "running"`. Request fields such as `max_wait_seconds` keep their snake_case names. The client's retry option, `maxRetries`, is camelCase.

```typescript
const client = new Anthropic({ maxRetries: 10 });
const tools: Anthropic.ToolUnion[] = [
  { type: "wait_20261101", name: "wait", max_wait_seconds: 600 },
];
```